`chat:read` is a Zoom classic OAuth scope described as "View Chat Message Info". The scope reference in the Zoom plugin of Anthropic's knowledge-work-plugins repository associates seven APIs with it: List shared spaces, List shared space members, List shared space channels, Get a shared space, List custom emojis, List pinned history messages of channel, and Get file info. Every one of them is a List or Get operation.